Additional Include Directories, found in Visual Studio under Project Properties → C/C++ → General, gets three entries in the Zoom plugin's Windows Meeting SDK skill. The first points at the `h` header folder of the Zoom Meeting SDK for Windows for the current platform target. The other two point at the include folders of the jsoncpp and curl packages installed with vcpkg.

```
$(SolutionDir)SDK\$(PlatformTarget)\h
C:\vcpkg\packages\jsoncpp_x64-windows\include
C:\vcpkg\packages\curl_x64-windows\include
```

The skill belongs to the partner-built Zoom plugin in Anthropic's knowledge-work-plugins repository.